# Deleting a Memory from a Memory Store in the Claude API (Beta)

A memory store in the Claude API holds individual memories, and both the store and each memory in it have their own IDs. The beta Delete a Memory endpoint removes one memory per call:

```
DELETE /v1/memory_stores/{memory_store_id}/memories/{memory_id}
```

Two path parameters, both strings, identify the target. `memory_store_id` names the store that holds the memory and has the form `memstore_...`. `memory_id` names the memory to remove and has the form `mem_...`.

The endpoint recognizes three headers, and each is marked optional. `anthropic-version` is a string, `anthropic-beta` is an array of AnthropicBeta values, and `anthropic-workspace-id` is a string.

When the deletion succeeds, the API answers with HTTP 200 and a confirmation object of type `BetaManagedAgentsDeletedMemory`. The sample below uses placeholder values:

```json
{
  "id": "id",
  "memory_id": "memory_id",
  "type": "memory_deleted"
}
```

The `type` field is always `"memory_deleted"`. `memory_id` carries the `mem_...` ID of the memory that was removed, and `id` is a deprecated field.

The scope of the operation is narrower than its name may suggest. A memory has versions, and deleting the memory leaves them in place. The List Memory Versions endpoint continues to return them for as long as they are retained. Each version is kept for at least the version retention period, counted from when that version was written. The exception is deletion of the memory store itself, in which case that minimum no longer applies.